"No entries" and "nothing happened" are different statements for a tab that was open before your automation connected to it. Requests sent and errors logged ahead of the attachment were never captured as entries, so a tab with plenty of earlier traffic can come back with a blank log. Keep this in mind when interpreting empty output from `read_console` or `read_network`, the optional log-reading members of the Claude API's browser use tool (`browser_toolset_20260801`).